A high school chemistry teacher has been taking a dozen screenshots of a long conversation with Claude so that a colleague can see how a lab lesson was planned. The images arrive out of order and cut off mid-sentence.

Claude's chat sharing replaces the screenshots with a single link. The teacher opens the chat and clicks the "Share" button in its upper right corner. A pop-out appears with a second "Share" button, and clicking that one creates the shareable link. The link leads to a snapshot of the chat, meaning the messages sent up to that moment. Anyone who has the link can view the snapshot, including a person the colleague forwards it to. Team and Enterprise plans don't allow public sharing; by default, their users share only within their own organization.